# Model-switch messages in Claude Code, by version

The same `/model` action has produced different messages across Claude Code releases, so the version matters when interpreting one.

## Before v2.1.260

When plugin hooks failed to load, the refusal read `plugin hooks could not be loaded, so PreModelSwitch hooks could not be checked; see the debug log`. A PreModelSwitch hook is one that must approve a model change. Claude Code tried the plugin load one more time and then turned down later switches for that session, including in organizations that managed no plugins. Restarting the session on these versions runs the plugin load again.

## Before v2.1.265

The confirmation after a switch was unreliable about saving. It said the model was `saved as your default for new sessions` even when the write to `~/.claude/settings.json` had failed.

## Before v2.1.323

Claude Code refuses a switch if it can't tell which PreModelSwitch hooks your managed plugins deliver. The reason contains `so organization-managed PreModelSwitch hooks could not be checked`, and the words ahead of that phrase identify the failure. There are two separate repairs. An update stops the refusal. Getting a failed plugin's hooks to run also requires fixing the plugin or asking your admin. For detail, start `claude --debug` from your shell, switch models, and open the debug log.

## Failed and unfinished saves today

A failed save is now reported as `couldn't save it as your default`, and an unfinished one has its own wording: `couldn't confirm it was saved as your default (~/.claude/settings.json is still being written)`. The latter appears once the write has run three seconds without completing. It keeps going in the background and may succeed, so check the model your next session opens on or repeat `/model <name>`.